**Conforming and off-format bids compared**

When the `supplier-quote-request` skill of the claude-for-manufacturing plugin handles a sourcing event, its request package asks suppliers to answer in a mandated response format, defined in the skill's `reference/bid-comparability.md`. The plugin's supplier-bid contract has the skill write one record per supplier response at ingest, laid out to mirror that format. Both kinds of response therefore get the same fields, and they differ in what fills them.

| | Conforming bid | Off-format bid |
|---|---|---|
| `conformance` | `conforming` | `off_format` |
| Fields | All filled | Gaps show exactly where the bid fell short |
| `fields_missing` | Present and empty | Names each mandated field not supplied |
| `breaks` | One entry per quantity break requested | The same entries, unpriced breaks included |
| `breaks[].unit_price` | Per-unit figure as stated | Null for any break quoted as a lot, a range or nothing |

Some handling is identical. For each break, `as_quoted` preserves the supplier's wording verbatim. The fields `lead_time_first_article` and `lead_time_production` store a lead time with its unit and its named start event, as in "5 working days from receipt of parts".

The row for `fields_missing` matters most, since the contract calls that list the reason it exists. Three bids laid side by side show a buyer three prices. They do not show that one supplier left out a lead time, gave no minimum order, or never said whether it accepts the right of access. To catch such omissions, the list is computed at ingest by a check of every mandated field, not by spotting whatever happens to stand out.